# The discernment-nudge skill and the evidence behind it

Discernment is the work of deciding whether Claude's output is accurate and relevant. One way to support it is to have Claude raise the question itself. Anthropic has published a skill for that purpose, named discernment-nudge. The skill detects complex tasks and prompts Claude to offer nudges for further validation, which helps a user notice what deserves checking before leaving the chat. In one example, it triggered after Claude completed a report on workers in the City of Philadelphia. Users can install the skill by asking Claude.

The Anthropic Education Report "How people check Claude's work," dated 2026-09-10, stated that the skill had been tested with a few enterprises. The resulting evidence suggested that inserting pauses into a workflow increases discernment. The report called this evidence directional, and it named intervention studies measuring the skill's impact on organizations as future work.

The report's interview findings carry their own limits:

- **Who took part.** Participants were Claude Academy registrants who selected themselves. There were 129 interviews, of which 94 were complete.
- **How the sample skews.** It leans experienced and technical, so the discernment challenges of newer users are underrepresented.
- **What kind of data it is.** Everything was self-reported. Memories of an error slipping through probably over-represent dramatic failures.

For these reasons the accounts are a catalog of practice within that one population. They do not set a universal benchmark, and the report makes no claim about how common any practice is among AI users broadly.